Checkable-artifact tasks are one documented exception to the rule that multi-model topologies (several models sharing one task) rarely belong in an eval-driven cost-reduction search for a Claude-powered app. The task qualifies when it produces an output that is visible and can be checked. The reasoning is that verification transfers between models and capability does not. Qualifying earns the topology a task-shape preflight only. The team must still beat the model×effort frontier, meaning the cost and score that single models reach at different effort levels.